Nkechi is adding an internal tool to Claude Desktop on 3P as a managed MCP server for analysts in a DoD tenant. A template from a commercial tenant sets `authFlow` to `broker` along with `tenantId`, and she needs to know what to change.

Brokered sign-in, through the operating system's built-in Microsoft sign-in component, works for managed MCP servers only with commercial and Microsoft 365 GCC tenants. In a GCC High or DoD tenant, the server signs in through the system browser. In the entry's `oauth` object she sets this key alongside `clientId` and `scope`:

```json
"authorizationServer": ["https://login.microsoftonline.us/TENANT_ID/v2.0"]
```

She removes `tenantId` and `authFlow` so both are unset, then registers the loopback redirect URI. If Conditional Access requires a compliant or managed device, browser sign-in satisfies it only when the browser is integrated with device identity.